Honeycomb is an observability platform for the new shape of software, and Anthropic includes it in its partners for Claude OpenTelemetry traces. New Relic, an intelligent observability platform, is included as well. Each accepts the OpenTelemetry Protocol (OTLP) and can therefore show traces from the Claude API and the Anthropic SDK, where a trace is the full record of one request through your system.